`mcp-tunnel` in the `kubectl` commands for a Helm install of a Claude Enterprise MCP tunnel stands for the install name. The commands that delete the setup token's Secret and run the tunnel client's `doctor` check work as written only when the install has that name:

```bash
kubectl -n mcp-tunnel delete secret tunnel-setup
kubectl -n mcp-tunnel exec <pod> -c tunnel-client -- \
  /tunnel-client doctor --config /etc/tunnel-client/config/tunnel-client-config.yaml
```

For an install with another name, put that name wherever `mcp-tunnel` appears.